**`workspace_id` in cost results**

`workspace_id` identifies the workspace that a cost belongs to in the results of the `cost_report` endpoint of Anthropic's Usage & Cost Admin API. For the default workspace the field is null. Code that attributes spending by workspace has to expect that null and treat it as the default workspace. The Claude Cookbook's Python cost export reads the field from a `result` entry this way:

```python
workspace_id = result.get("workspace_id", "")  # null for default workspace
```